The founder of a small events company abandoned an earlier automation tool because it demanded keys for every service before showing anything useful. Now he wants an agent that posts venue updates to Slack, and he expects the same wall.

The Claude Managed Agents onboarding flow, run with `/claude-api managed-agents-onboard`, shares a philosophy with the Console quickstart: "value before credentials". In the onboarding flow he gets from idea to a runnable session (one run of the agent) before any request for authentication.

Credentials are handled in two moments. Each is flagged when the agent design makes it relevant: as a Slack MCP server is suggested, the credential it implies is named. Collection happens once, at session setup, where the credential binds in `sessions.create()` and a smoke test exercises it.